Hana, a solo app developer on a Pro plan, set up three jobs that review her code overnight. She assumed that work done while she sleeps comes out of a separate allowance, and she wants to know what it actually counts against.

Those jobs are Claude Code cloud scheduled tasks, formerly routines, which run a saved prompt automatically in the cloud. They are in research preview and are available on Pro, Max, Ultra, Team, and Enterprise plans. Scheduled tasks draw down subscription usage the same way interactive sessions do, so Hana's overnight reviews use the same subscription as her daytime work with Claude Code.

She can see her current consumption at claude.ai/settings/usage. Hourly limits on starting runs also exist, and those are counted separately from subscription usage.